**I like the idea of skills in Claude Cowork but have no clue what to make one for. How do I pick?**

Look for a process you repeat. A skill is a reusable playbook that teaches Claude to do a particular kind of work your way, so recurring work is the natural fit. Good candidates include a report you run, a format you always use, or a checklist you follow. Another useful signal is any recurring process that you're tired of re-explaining. Jot one down as your first candidate. You don't have to build it right away; you can come back and build it with Claude when you have time.